**Restore or delete? Choosing the rollback after an incident cap raise**

After a Claude Enterprise responder's cap has been lifted with the Spend Limits API, the incident system eventually marks the incident closed, and the spend limit has to go back. The right move depends on the member's state before the raise, so that state must be captured early. In the Python SDK, call `client.beta.organization.spend_limits.effective.list(user_ids=[...], period=["monthly"])` and save the cap, and only then write the higher amount with `client.beta.organization.spend_limits.set(...)`.

**Case one: the member already had a per-user override.** An override is a limit set on that individual. Restore the spend limit you saved.

**Case two: the member had no override.** Such a member was inheriting a limit from a group, seat-tier, or organization default. Remove the temporary override with `DELETE /v1/organizations/spend_limits/{spend_limit_id}`, and inheritance takes over again.

**Why the cases must not be swapped.** Deletion sends the member to whatever the hierarchy supplies. Picture a member whose only limit was a personal override, in an organization with no default at the group, seat-tier, or organization level. Deleting the override makes that member unlimited, which is a looser state than before the incident. A rollback script cannot add a default as a backstop, because the API writes per-user overrides and nothing else. Defaults are configured in claude.ai Organization settings.

**The step common to both cases.** If the responder was also placed in an incident-responders group for broader access, that membership ends at close as well, with `DELETE /v1/organizations/rbac_groups/{rbac_group_id}/members/{user_id}`.

The Spend Limits API is not offered to Claude Platform (Claude Console) organizations. Its `POST` and `DELETE` endpoints need the `write:spend_limits` scope on an Enterprise Admin API key.